Windsor.ai for YouTube & Video, a Claude marketplace plugin, reports daily metrics for a YouTube channel. These are views, watch time, average view duration, likes, comments, shares, and subscribers gained and lost. Beyond the daily figures, the plugin ranks a channel's top videos, and the ranking can be based on views, watch time or engagement.